**Which models read Claude Sonnet 5.5's thinking blocks**

Claude Sonnet 5.5's `thinking` blocks are read by Claude Opus 5.5, Claude Fable 5.2, Claude Mythos 5.2, Claude Opus 5.6 and Claude Sonnet 5.6, and by no other model besides Claude Sonnet 5.5 itself. When a conversation moves to a model that does not read them, for example through a server-side fallback to Claude Sonnet 5, the Claude API drops the blocks with the reason `model_binding_mismatch`. The response is a 200 whether `prefix_mismatch_behavior` is `"error"` or `"drop_block"`.